**If I use a Fable reset, does my Claude weekly usage go back to zero?**

Only the Fable portion is cleared. A Fable limit reset, offered to eligible paid plans for the Claude Fable 5.2 launch, returns the weekly usage you spent on Fable 5.2, Fable 5.1, and Fable 5. Weekly usage on other Claude models stays put. Suppose you're at 80% of your weekly limit, with 50% from Fable models and 30% from other models. After the reset you're at 30%.

The five-hour limit is treated differently. If your account has one, the reset refills the entire five-hour window, and that includes whatever you spent on non-Fable models.